Teo manages a small apartment building and likes to know what an add-on can do before he relies on it. He is considering one that finds local professionals for repair work from inside Claude, and his question is simple: which actions does it offer?

The add-on is the Thumbtack plugin for Claude, and its marketplace listing names four tools, which are the separate functions that the plugin provides:

```
Search_home_service_pros
filter_home_service_pros
get_reviews_for_pros
get_category_recommendations
```

Going by their names, the first searches for home service pros and the second filters them. The third gets reviews for pros, and the fourth gets category recommendations. Only `Search_home_service_pros` begins with a capital letter in the listing, while the other three are written entirely in lowercase. Teo wanted to see reviews before hiring anyone, and `get_reviews_for_pros` is the Thumbtack tool named for that job.